**Why a local MCP server logs to stderr**

Because stdout is reserved for the Model Context Protocol (MCP) itself, a local MCP server launched by a Claude Code plugin should write its log output to stderr. Stdin is likewise not the place for configuration, which belongs in `args` or `env`. File locations are best given as absolute paths or with `${CLAUDE_PLUGIN_ROOT}`, and crashes of the server call for graceful handling. All four points are among the stdio best practices in the plugin-dev plugin's mcp-integration reference.